A developer in a Model Context Protocol (MCP) working group helped add a new capability that turned out to be a poor fit. Since it is recent, she assumes it can be pulled out quickly, without the long goodbye that older features get.

Being new does not shorten the timeline under SEP-2596, MCP's feature lifecycle and deprecation policy (created 2026-04-17). The policy applies the same twelve-month deprecation floor to every Active feature and has no maturity tiers. Shortening the floor is reserved for a security risk and takes a SEP. Whether MCP should adopt an Experimental tier with a shorter or zero window was left for a follow-up SEP. She should plan on at least twelve months, measured from the release of the revision that marks the feature Deprecated, or pursue the Experimental tier as a separate proposal.